"Add a new appendix; don't rewrite the existing sections" leaves Claude one sensible course of action in Claude Cowork, while "Update the file" allows either an addition or a rewrite. In the same way, "Remove the section from the draft, but keep the file" states the intended result, while "Cut the section" could be taken as hiding content from view or deleting it from the file. Spelling out the action matters when a misreading couldn't be undone. The practice is to be specific about destructive verbs.